Interviewers for a sample Senior Product Manager hire get a document that reminds them in one paragraph what they are assessing and maps every stage to its interviewer and competency. It then devotes a section to each interview round and closes with a rubric for scoring and a guide for the debrief. That layout follows `interview-guide-structure.md`, and the document is the interview guide in the worked example of the job-post-builder skill in Anthropic's Small Business plugin.